After rolling out a launcher script for Claude Code, a help-desk technician called Kwame needs to know whether a colleague's laptop really uses it. His habit has been to scroll through process lists and guess.

Claude Code offers two direct checks for problems with `CLAUDE_CODE_PROCESS_WRAPPER`, the environment variable that names the launcher. Inside Claude Code, Kwame can open `/status` and look at the Self-exec entry, which shows the resolved launch command. `/status` also warns when the running background service, the process that hosts background sessions, doesn't match that command. From a shell, he can run this instead:

```bash
claude daemon status
```

If the value turns out to be wrong, he fixes it in the `env` block of settings and runs `claude daemon stop --any`, so that the next dispatch starts a wrapped service.